Staying in the same sandbox for a second Claude API request takes one value from the first response. With the Python SDK, where `first` is a response in which Claude ran code:

```python
second = client.messages.create(
    model="claude-opus-5-6",
    max_tokens=4096,
    container=first.container.id,
    messages=[{"role": "user", "content": "List the files in /tmp"}],
    tools=[{"type": "code_execution_20250825", "name": "code_execution"}],
)
```

The ID comes from the top-level `container` object that the code execution tool adds to the response, alongside an `expires_at` timestamp.